Once AI makes a product quick to implement, what sets that product apart is the experience of using it. A builder therefore needs to understand design as well as implementation. Claude Academy's "AI Fluency for Builders" course makes this argument in Lesson 7, "Discernment for user experience", and names the needed ability design literacy, which it counts among the core skills of a builder.